A legal operations manager named Tomas wants his team's check-in emails to outside law firms drafted once a week, and he wonders whether the drafting can start by itself.

With the oc-status skill in the litigation-legal plugin (Anthropic's GitHub repository anthropics/claude-for-legal), automated scheduling requires a scheduled-tasks integration, and that integration is not bundled. To get a weekly run without it, Tomas sets a recurring reminder, for example Monday morning on his calendar, to invoke:

```
/litigation-legal:oc-status
```

The skill is meant for three kinds of request: outside counsel (OC) status requests, weekly outside counsel check-ins, and per-matter status emails drafted from the portfolio log, the plugin's `_log.yaml` file of matters. Tomas's weekly routine is the second kind, and the reminder supplies the timing.